**Q: I always set my own temperature to control randomness. Pointed my code at `claude-opus-4-8` and now I get a 400. Bug?**

It's expected behavior. On Claude Opus 4.8, setting any of the sampling parameters `temperature`, `top_p`, or `top_k` to a non-default value returns a 400 error. Swapping `temperature` for `top_p` or `top_k` won't help, because all three fall under the same rule.

Falling back to Claude Opus 4.7 doesn't avoid it either, since that model rejects non-default values for these parameters in the same way. To fix the request, stop sending your custom values, so that `temperature`, `top_p`, and `top_k` stay at their defaults.